**Q: I figured escalation in the customer-research skill was purely about topic, like pricing or legal stuff. If the topic is harmless, Claude answers. Have I got that right?**

Not quite, since circumstances can trigger it too. Beyond sensitive topics, the customer-research skill in Anthropic's customer-support plugin tells Claude to escalate or verify in four more situations: the answer could set a precedent or create expectations, the research turned up contradictory information across sources, the answer requires specialized expertise that is lacking, or the customer is at risk and a wrong answer could make the situation worse. A question on an ordinary subject can therefore still call for verification, for instance when two documents give conflicting answers to it.